**Q: I attached a bundle and wrote instructions for a channel shared between our Sales and Support workspaces in Enterprise Grid. Claude Tag replies but ignores both. Why?**

When a channel spans several Enterprise Grid workspaces that all belong to one Claude organization, and **Respond in all channels** is on, Claude Tag replies using only the access and settings on your organization's **Slack** page (under **Claude's access > Channels**). Bundles, instructions, and memory set on a workspace or on that channel don't reach it, and there is no per-channel override.

Claude explains these limits in a thread notice, but not on every reply. Also, where guest access (**How should Claude work in channels with guests**) is at its default **Restrict**, the guest check runs first and can refuse the reply.